**How long the previous inference credential should overlap the new one**

About three days is the overlap to plan for running devices on Claude Desktop 20.12914.0 or later, because the relaunch that applies a new inference credential can wait on unfinished work or a locked keychain. The minimum without those waits is roughly one day: one re-check of the bootstrap server plus the relaunch window. A bootstrap server is the HTTPS endpoint that returns each user's configuration. The two timers behind the one-day figure are `configRecheckIntervalMinutes`, which defaults to 10 minutes, and `relaunchEnforcementHours`, which defaults to 24 hours.